**I learned that a server block without a result means "not started yet". Does that hold for programmatic tool calling?**

No. With programmatic tool calling on the Claude API, a `tool_use` response can look like the mixed case (a client call next to a server call with no result), but nothing has been deferred. The client `tool_use` block was issued by code running inside the `code_execution` tool rather than by Claude directly, and its `caller` field names the `code_execution` block that made the call.

That code has already started and is paused, waiting for your `tool_result` blocks. Sending them resumes the execution; it doesn't launch a new tool. Pass back the `id` from the response's `container` field in that follow-up request as well.